**`$env:HTTP_PROXY` and `$env:HTTPS_PROXY` in the Claude Code PowerShell install**

`$env:HTTP_PROXY` and `$env:HTTPS_PROXY` set the proxy address for a Claude Code install in Windows PowerShell. Run these commands in a new PowerShell window, substituting your proxy's address:

```powershell
$env:HTTP_PROXY = 'http://proxy.example.com:8080'
$env:HTTPS_PROXY = 'http://proxy.example.com:8080'
irm https://claude.ai/install.ps1 | iex
```

Windows PowerShell 5.1, the version included with Windows, has an extra requirement. Before running the commands, make sure the proxy is also set on the Windows **Settings > Network & internet > Proxy** page, because the install script downloads through that proxy.